Getting the actual bytes of a file that chat messages refer to, rather than a description of it, requires its own request in the Claude Compliance API. Append `/content` to the file's path and send a GET, giving `/v1/compliance/apps/chats/files/{claude_file_id}/content`. That call downloads the binary content of the file identified by `claude_file_id`.